"I ask Claude how to structure the quarterly donor report, then I still spend two days making it," says the operations lead at a small nonprofit. He gathers the gift records, works out the trends, builds the tables and writes the file himself.

What he needs is Claude Cowork, a mode of Claude inside the Claude desktop app. Its core mental model is delegating, not just chatting. The user describes an outcome and hands Claude an entire piece of work, including context-gathering, analysis, file production and tool use. Claude plans, executes and delivers it completed.

In practice, he points Cowork at the folder holding the gift records, connects the apps with the related context, and states the result: a quarterly donor report with giving trends and summary tables. Claude shows its plan before starting and saves the finished report to that folder.